Before pitching investors, the founder of a trip-itinerary planner needs a monthly cost line in a spreadsheet. He expects about 10M tokens sent to Claude and 2M tokens generated, and he has not yet settled on a model.

The Claude API prices input tokens (what the app sends) and output tokens (what the model writes) separately, per 1M tokens:

| Model | Input | Output | His month |
|---|---|---|---|
| `claude-opus-5-6` | $4.00 | $20.00 | $40 + $40 = $80 |
| `claude-sonnet-5-6` | $2.00 | $10.00 | $20 + $20 = $40 |
| `claude-haiku-5-5` | $0.10 | $0.50 | $1 + $1 = $2 |

On all three models an output token costs five times as much as an input token, which is why his 2M output tokens weigh as much as his 10M input tokens. Price is one part of the choice: `claude-opus-5-6` is the default for most tasks, and `claude-haiku-5-5` is meant only for simple, speed-critical ones.